Deals, partnerships, fundraising and regulation are handled together just before a competitive deck's synthesis. Merger and acquisition transactions are reported with multiples and rationale, using the table format found in `references/schemas.md`, alongside trends in partnerships, patterns in capital raising and regulatory developments. In the competitive-analysis skill that Anthropic publishes in its anthropics/financial-services GitHub repository, this material is Step 8, strategic context.